**Q: Surely if I add someone to both `team-platform` and `team-data`, Claude apps gateway merges the two policies and lets them use both teams' models?**

It doesn't by default. Claude apps gateway applies the first policy under `managed.policies` that matches, so a developer who is in only those two groups receives whichever team policy is listed first. With `team-platform` on top, that developer is limited to `platform-claude-opus-4-8` and can't use `data-claude-opus-4-8`. To allow both, add the developer to a dedicated IdP group for the pair, such as `team-platform-and-data`, and give that group a policy listing both ids, placed above the single-team policies in `gateway.yaml`.